Eligible, with restrictions for Covered Models: that is the status Claude Platform gives to `/v1/messages` requests made with `inference_geo` under zero data retention (ZDR). The `inference_geo` parameter is the data residency control that picks the geography where model inference happens. Adding it to a Messages API request leaves the request ZDR-eligible, but the eligibility is not unconditional, since models classed as Covered Models are subject to restrictions.